An error can appear when a cached search result in the first user message has citations switched on but the one your tool returns leaves them off, which is the default. The Claude Messages API rejects requests whose `search_result` blocks disagree on this setting, whichever way each block arrived. The fix is to give all of them the same value, written `citations={"enabled": True}` in Python SDK code and as below in JSON.

```json
{
  "type": "search_result",
  "source": "https://docs.company.com/pricing",
  "title": "Pricing Plans",
  "content": [{ "type": "text", "text": "The Enterprise plan has custom pricing." }],
  "citations": { "enabled": true }
}
```